`accepted_risk` is the `status` on an `org_security_control_attestation_updated` activity in the Compliance API Activity Feed when someone accepts the risk of not meeting a security control. Anthropic's sample SIEM (security information and event management) rule for Security posture alerts on it so that a second person can review the decision. The query is in no particular query language:

```sql
type == "org_security_control_attestation_updated"
AND status == "accepted_risk"
AND actor.type != "system_actor"
```

The last line excludes automatic changes.